**Q: Is `ports` on the rule-created activity always the full list?**

Not always. In the Claude Compliance API (`GET /v1/compliance/activities`), the `ccr_agent_proxy_rule_created` activity records a new agent proxy rule, which decides what happens to a session's matching outbound requests. Its optional `ports` array holds the TCP ports the rule matches as numbers, for example 443. The array includes at most 100 entries.

The boolean `ports_truncated` tells you whether that cap was hit. When it is true, the configured set is larger than the array and some ports are omitted:

```json
{
  "type": "ccr_agent_proxy_rule_created",
  "ports": [443],
  "ports_truncated": false
}
```

Check `ports_truncated` before concluding that a port missing from the array isn't matched by the rule.